Inference hooks, through their label checks, let an organization allow or deny uploads by Microsoft Purview sensitivity label, the classification (such as Confidential) applied to a file with Microsoft Purview Information Protection. Anthropic's Compliance API plays a different role with the same labels. It returns the labels that a file had at upload, in the `purview_sensitivity_labels` field, as a beta for Claude Enterprise organizations. Use it for review, and use label checks when the label should decide whether the upload goes through.